Image limits on a Messages API request also cover images that came from Model Context Protocol (MCP) tools. When a conversation using the beta MCP connector and the `mcp-client-2026-11-21` header continues, the developer sends the assistant message back unchanged, including the `image` blocks in its `mcp_tool_result` blocks. Those returned images count toward the image limits of that request.